**Q: Getting `529` errors from self-hosted Claude Managed Agents on Docker Compose. I've always read 529 as "busy, try again". Should I keep retrying?**

Check one thing first. If the requests that fail are ones that write data, look immediately at whether Docker's disk is full. On Linux, one way is:

```bash
df -h
```

Speed matters because session volumes and the database live on the same disk. Once it fills, PostgreSQL can stop within minutes, and at that point reads begin failing as well.

If the disk has free space, your reading may be right: the server might be under load, and retrying the request is the correct move.